Henrik, a landscape architect, is sure that most of his Claude chats last month concerned planting plans, yet his breakdown gave travel planning a larger share than seemed right.

The breakdown is part of Claude's monthly recap (Reflect), available on Free, Pro, Max and Ultra plans with memory on. Its "What you used Claude for" area shows each theme with a short description and a percentage. Claude generates the summary and the topic breakdown from your chats and from your sessions and tasks in the cloud, so the proportions or the narrative can occasionally be inaccurate.

To report the problem, Henrik scrolls to the bottom of the recap page, where two thumbs rate the recap, and uses that feedback to flag what looks wrong.